**Background mode for computer use in the Claude Code CLI**

Background mode is one of two ways that computer use, the feature that lets Claude open apps, click, type, and see the screen, runs in the Claude Code CLI. It leaves your Mac available to you while Claude works. Two conditions must both hold: macOS 15 or later, and Claude Code v2.1.340 or later. If either is missing, Claude takes full control of your screen for the work. Computer use itself needs macOS 14 or later and an interactive session, and it is offered on Pro, Max, and Ultra plans and in public beta on Team and Enterprise.